A freight broker is retiring a rate-lookup plugin that Claude uses in Slack. The developer removed it once, and the nightly pipeline put it back.

Order matters when clearing a plugin from Claude Tag Bundles, which give Claude tools in attached Slack channels and workspaces. Using the Claude Tag API, in beta for Claude Enterprise organizations only:

1. Delete the plugin's ID from every list the pipeline sends, so it isn't added again.
2. List the Bundles, read each one's plugins, and note which hold it.
3. Update each of those Bundles with its full, freshly read list minus that ID.
4. Where the API refuses a Bundle that it can't change, remove the plugin from that Bundle in claude.ai.

Other attachments that the listing can miss are then removed in claude.ai. An already running session might keep the plugin.